**Q: I'm building a little dashboard that shows what guidance the advisor gave during a Claude Managed Agents session. Where does that guidance show up?**

Read it from the session's event stream. In Claude Managed Agents, an advisor is a model that the session's primary thread can consult mid-turn, enabled (in beta) through the `advisor` setting in the agent's `multiagent` block. Its advice is delivered as thread events on that stream.

The Messages API does this differently: there, the advice is returned in `advisor_tool_result` blocks in the response. Managed Agents doesn't deliver advice in those blocks, so a dashboard covering both products needs two paths, one that reads response blocks for the Messages API and one that reads thread events for Managed Agents.